**Create, List and Get RBAC Group (Claude Platform Organization API)**

Create RBAC Group, List RBAC Groups and Get RBAC Group are Claude Platform Organization API endpoints for RBAC Groups, the groups of users kept in the Claude Enterprise tenant:

```
POST /v1/organizations/rbac_groups
GET /v1/organizations/rbac_groups
GET /v1/organizations/rbac_groups/{rbac_group_id}
```

The `POST` creates a group in the tenant, and any group created via the API has source type `"direct"`. The first `GET` lists the tenant's groups, while the second retrieves one group by its ID.